The `attempts` loop is the core of a Python pattern for fallback credit recovery (Claude Platform beta). After `claude-opus-5-5` refuses, each `(messages, token)` pair goes to `claude-opus-4-8` until one succeeds:

```python
def send(model, messages, token=None):
    return client.beta.messages.create(
        model=model,
        max_tokens=1024,
        cache_control={"type": "ephemeral"},
        messages=messages,
        fallback_credit_token=token or anthropic.omit,
        betas=["fallback-credit-2026-07-01"],
    )

for index, (retry_messages, retry_token) in enumerate(attempts, start=1):
    try:
        response = send("claude-opus-4-8", retry_messages, retry_token)
        break
    except anthropic.BadRequestError:
        if index == len(attempts):
            raise
```

A 400 error advances the loop, and the last one is re-raised. The first request uses the same `send` settings.